An IT administrator at an architecture firm supports staff on Macs, Windows workstations, and a few Linux rendering machines. Several people report that a home-built drawing-index integration in Claude Desktop stopped responding, and she wants to send one message telling everyone which folder to zip up and return to her.

The integration is a Model Context Protocol (MCP) server, and Claude Desktop, acting as its client, writes log files to a fixed folder on each operating system. On macOS the folder is `~/Library/Logs/Claude`. On Windows it is `%APPDATA%\Claude\logs`. On Linux it is `~/.config/Claude/logs`. The paths differ in more than their prefix: macOS places `Claude` inside `Logs`, while Windows and Linux place a lowercase `logs` folder inside `Claude`. Her message should therefore list all three paths exactly, and staff can look for the files matching `mcp*.log` inside.